A freelance web developer left Claude Code tidying a client's project in auto mode, the permission mode where a classifier model reviews actions instead of the person. Coming back from lunch, she saw that one step had been stopped, even though it was something she wanted done. She wondered whether she had to switch modes and redo the work by hand.

She doesn't. When the auto mode classifier blocks an action, Claude Code can show a notification, and it records the action in a list she can open with:

```
/permissions
```

The blocked step appears under the **Recently blocked** tab. Approving it there lets Claude retry the action. Not every block is listed: when the classifier gives no verdict at all, because a separate safety check refused its request or its response didn't parse, the action is blocked without appearing on that tab.